**Tracing exercise: which branch runs for each event?**

Follow this Anthropic Python SDK loop through a shortened Claude Opus 5.6 response in which the model chose to think.

```python
client = anthropic.Anthropic()

with client.messages.stream(
    model="claude-opus-5-6",
    max_tokens=20000,
    thinking={"type": "adaptive", "display": "summarized"},
    messages=[{"role": "user", "content": "Plan a no-downtime move of a 2 TB orders table."}],
) as stream:
    for event in stream:
        if event.type == "content_block_delta":
            delta = event.delta
            match delta.type:
                case "thinking_delta":
                    print(delta.thinking, end="", flush=True)
                case "text_delta":
                    print(delta.text, end="", flush=True)
```

| Event | Index | Result |
|---|---|---|
| `message_start` | none | Skipped by the `if` |
| `content_block_start` (`thinking`) | 0 | Skipped |
| `thinking_delta` | 0 | Summary prints |
| `signature_delta` | 0 | Passes the `if`, matches no case |
| `content_block_stop` | 0 | Skipped |
| `content_block_start` (`text`) | 1 | Skipped |
| `text_delta` | 1 | Answer prints |
| `content_block_stop` | 1 | Skipped |
| `message_delta` | none | Skipped |
| `message_stop` | none | Skipped |

The summary appears above the answer on screen because the thinking block streams first, at index 0, and closes before the text block opens at index 1.

*What would the loop print without `display: "summarized"`?* Many Claude models omit the summary by default, and `"omitted"` is the default on Claude 4.7 and later models and Claude Mythos Preview. The thinking deltas would then carry no text, and only the answer would be visible.

*What does the loop never see?* It ignores `message_delta`, where `stop_reason` changes from the `null` of `message_start` to `end_turn` in this response.